**No notification reaches the agent when its memory change is dropped**

An agent can edit or delete a memory file, see the tool call succeed, and have the change discarded at the next sync because the stored memory changed too. The agent is told nothing about it. If several self-hosted Claude Managed Agents sessions (beta) share a `read_write` memory store and you want to know whether any of them lost work this way, there is a single indication to look for: the warning that appears in the worker's log.